**Q: Auto mode in Claude Code sometimes denies a command I actually wanted. How do I see those denials, and can I retry, either by hand or from a hook?**

Claude Code 2.1.89 added both routes. For automation, it introduced the `PermissionDenied` hook, which fires after the auto mode classifier denies something. The hook can return this to tell the model that it can retry:

```
{retry: true}
```

For manual handling, the same release made commands denied in auto mode show a notification and appear in `/permissions` under the Recent tab. From that tab you can retry a denied command by pressing `r`.